# Threat model: forged approvals in a Managed Agents session

**System.** A Python client built on the Claude Managed Agents reference custom tool loop. When a call arrives with `evaluated_permission` equal to `"ask"`, it waits for a decision in this form:

```python
{
    "type": "user.tool_confirmation",
    "tool_use_id": call.id,
    "result": "allow" if approved else "deny",
}
```

**Rule that creates the exposure.** The loop treats the first processed `user.tool_confirmation` for a call as final, and it does not check the sender. A confirmation that is only queued doesn't count yet, because the server can still drop it.

**Why the rule is useful.** The approval may come from a second client, such as a teammate's dashboard. It may also come from an earlier run of the same process, sent before a restart. If your own prompt is still open when an allow is processed, the loop ends that prompt.

**Threat.** A script can send the same event for its own call and so approve itself. It needs only one of three credentials:

- an API key
- a Claude API access token
- a self-hosted worker's cloud credentials

**Primary control.** Put all three where scripts cannot use them.

**Fallback control.** Where that separation is impossible, the event is not proof that a person agreed. Write your user's answer to your own record first, and send the confirmation afterwards. Before executing any `ask` call, look up the record and run the tool only if it says allow. A forged allow then has no matching entry, and your client does not run the tool.